The **Identity and access** page in Claude for Government is where the priority order of directory groups, the groups an identity provider pushes over SCIM, is set. A tenant administrator sets that order, and it cannot be rearranged at the organization level. The order matters because a person in several groups receives Config settings only from their highest-priority group that has any configuration.